A developer on an invoicing product wants a unit test proving that her Java request factory attaches certain extra values, ones with no dedicated builder method, to every Claude request. Her current test starts a fake server just to inspect outgoing traffic.

A simpler check exists in the Anthropic Java SDK. Undocumented parameters placed on a params builder remain readable on the built object through three accessors: `_additionalHeaders()`, `_additionalQueryParams()` and `_additionalBodyProperties()`.

```java
MessageCreateParams params = MessageCreateParams.builder()
    .maxTokens(1024L)
    .addUserMessage("Describe this line item")
    .model(Model.CLAUDE_OPUS_5_6)
    .putAdditionalHeader("Secret-Header", "42")
    .putAdditionalQueryParam("secret_query_param", "42")
    .putAdditionalBodyProperty("secretProperty", JsonValue.from("42"))
    .build();

System.out.println(params._additionalHeaders());
System.out.println(params._additionalQueryParams());
System.out.println(params._additionalBodyProperties());
```

Each accessor matches one kind of `putAdditional` method, so her test can inspect what the factory set on `params` without sending anything.